Under Legacy ZDR (legacy zero data retention), Anthropic keeps no customer prompts or responses at rest once the API response has been returned, except where needed to comply with law or combat misuse. On the Claude API, the arrangement applies to the Messages API and the Token Counting API, and coverage is decided feature by feature. Anthropic's feature eligibility table lists which API features each data handling arrangement covers, and only the features it shows as eligible are included. A feature marked "No" is excluded even if it is called through `/v1/messages`. Code execution is one such feature.